**Q: Which port and health check path should the load balancer use for Claude apps gateway on ECS Fargate?**

Use HTTP on port 8080 with IP targets, and health-check `/readyz`. The target group is what the internal Application Load Balancer's HTTPS listener forwards to, and 8080 matches the port that the `gateway` container exposes. In the worked AWS example for Claude apps gateway, the private endpoint between Claude Code and Amazon Bedrock, it is created like this, with `$VPC_ID` as your VPC:

```bash
TG_ARN="$(aws elbv2 create-target-group --name claude-gateway \
  --protocol HTTP --port 8080 --vpc-id "$VPC_ID" --target-type ip \
  --health-check-path /readyz \
  --query 'TargetGroups[0].TargetGroupArn' --output text)"
```

Treat these values as a working example for customer-managed infrastructure that you adapt, since the setup isn't a supported production deployment.